A crime-novel research assistant helps authors check plot details. Now and then a request to Claude Fable 5.2 (`claude-fable-5-2`) is declined by a classifier, and the app's only response is a gray box reading "Something went wrong." Writers rephrase, click again, and eventually give up.

Claude Platform covers this case with refusals and fallback. A classifier refusal is a request that a classifier declines. An application built on Claude Fable 5.2 can handle that refusal and fall back, which means retrying the request on another Claude model.

In practice the developer separates classifier refusals from ordinary failures in the app's error handling, selects a second Claude model as the fallback, and sends the refused request there. The author's question then gets a second attempt on a different Claude model instead of ending at the first refusal.